**A teammate wants to build a client-side buffer that holds messages until the agent finishes. Is that required with Claude Managed Agents?**

Usually not. A Claude Managed Agents session accepts events while it is `running` as well as while it is `idle`, and messages are queued and processed in order.

Your client does need to handle two exceptions. A session that is waiting on you (`stop_reason: requires_action`) or paused at its budget (`budget_reached`) accepts only settle events, meaning events that resolve work in progress instead of starting new work: `user.tool_confirmation`, `user.tool_result`, `user.custom_tool_result` and `user.interrupt`. Async tools loosen the first exception: with them, a session waiting on you usually accepts a `user.message` too.